**Q: What does creating a Managed Agent with my own tool look like in Python?**

Call `client.beta.agents.create` from the Anthropic Python SDK's beta surface with `name`, `model`, `system` and `tools`. You can optionally add a `metadata` dict. A custom tool is an entry in `tools` with `"type": "custom"`, a `name`, a `description` and an `input_schema`:

```python
agent = client.beta.agents.create(
    name="cookbook-mongodb-notes",
    model=MODEL,  # your model ID
    system="You answer questions about the user's notes.",
    tools=[
        {
            "type": "custom",
            "name": "find_notes",
            "description": "Return stored notes, optionally filtered by tag (e.g. 'todo', 'idea').",
            "input_schema": {
                "type": "object",
                "properties": {"tag": {"type": "string", "description": "optional tag filter"}},
                "required": [],
            },
        },
    ],
)
```

Here `required` is empty, so `tag` is optional. In Claude Managed Agents, your own process runs `find_notes` when the agent calls it and the session pauses with `requires_action`.